**Argo CD sync during the sandbox move**

Argo CD's automated sync, like any other automated sync, has to be off while self-hosted Claude Managed Agents sandboxes on GKE move to the Agent Sandbox `v1beta1` API. The condition for turning it back on is about content: the source it syncs from must match what the move changed. One such change is removing `gke.sandboxAPIVersion` from each environment's sandbox values file, `cma-values.yaml`, where it was set.